**Can Claude ask for a shorter or longer wait?**

Shorter, yes. Longer than the cap, no. In Anthropic's Python async tool loop for the Claude Messages API, a response made only of `wait` calls is left unanswered for at most `MAX_WAIT_SECONDS`, which is 600. A request for 45 seconds brings the limit down to 45. A request for 1200 leaves it at 600. Requests for 300 and 90 in the same response give 90. A missing or non-integer value is ignored. The input that carries the request is `timeout_seconds`, applied with:

```python
if isinstance(timeout, int):
    limit = min(limit, timeout)
```